**Unsplash plugin for Claude: it has tools for fetching existing collections, featured ones included, right?**

Right. The tool list for the Unsplash plugin in the Claude marketplace includes `get_featured_collections` along with several other retrieval tools. `get_collection` and `get_assets_from_collection` cover a collection and the assets in it, while `get_related_collections` and `get_user_collections` cover related collections and a user's collections. The list also has `get_current_user`, which concerns the current user and not a collection.